**Q: The Python example reads `ANTHROPIC_API_KEY`. Does that mean any key we have lying around will do for spend by project tag?**

It has to be a specific kind of key. Reports by project tag in the Usage and Cost Analytics API (beta, Claude Enterprise organizations only) require an Analytics API key that carries the `read:analytics` scope. `ANTHROPIC_API_KEY` is just the environment variable that the Python sample reads it from when it runs `client = anthropic.Anthropic()`.

Your organization's primary owner is the person who turns on the Analytics API and creates that key. Watch out for one exception: a key that belongs to a parent organization can't report by project tag.